A yoga studio owner normally reviews her upcoming posts on a Notion page. Today the link between Claude and Notion isn't available, and she wonders whether her calendar gets lost or her preference forgotten.

Neither should happen under the social-content-engine skill in Anthropic's Small Business plugin. The skill keeps its working record in `content-calendar.md`, whose `Home:` line names where the owner views the calendar. When that line names Notion or Trello but the connector is not available during a run, the skill tells Claude to do three things: keep the file current, deliver the artifact view of the calendar, and say that the named home was skipped and why. It also says not to clear the line. The `Home:` line is how her choice survives between sessions, so it stays pointed at Notion for later runs.